**The `limit` query parameter**

`limit` is an optional numeric query parameter of the Claude API's List Compliance Role Permissions endpoint, which lists the permissions of one role in an organization. It sets the maximum number of results that a response contains. Leaving it out applies the default of 500. The smallest accepted value is 1 and the largest is 1000. This request asks for the largest allowed number:

```
GET /v1/compliance/organizations/{org_uuid}/roles/{role_id}/permissions?limit=1000
```